A translation service stores each publisher's renewed tokens and stamps the expiry by adding the lifetime to the clock reading at save time. After a slow response, the stored expiry falls later than it should.

For Linked billing, part of the Claude Platform OAuth beta, expiry times count from when you sent the refresh request. The response gives two lifetimes: `expires_in` for the access token, which bills the customer, and `refresh_token_expires_in` for the refresh token, which obtains new tokens. In Python, take the timestamp before posting; here `request` is the refresh body:

```python
import time

import httpx2  # comes with the Anthropic SDK

issued_at = int(time.time())
response = httpx2.post(
    "https://auth.claude.com/v1/oauth/token",
    json=request,
    timeout=httpx2.Timeout(10, connect=2),
)
body = response.json()
expires_at = issued_at + body["expires_in"]
refresh_expires_at = issued_at + body["refresh_token_expires_in"]
```

Both stored values are Unix seconds. The fragment omits error handling.